One hour is the access token lifetime that the Authentication Guide in the Zoom plugin for Claude gives for both of Zoom's OAuth methods. The two differ in purpose and in refresh: the method for acting on a user's behalf, User OAuth 2.0, also comes with a refresh token good for 15 years, while the method for backend automation is Server-to-Server OAuth. A custom lifetime belongs only to the third option, JWT, which the guide labels deprecated and ties to legacy integrations.